Suppose you registered a Google Cloud Storage bucket for Enterprise Frontier Safeguards (beta) customer-owned storage and then noticed a mistyped project number or the wrong region. As long as no workspace is using the bucket yet, the remedy has two steps: remove Anthropic's record of the bucket, called the External Storage, and submit a new Admin API registration with the corrected value. This delete-and-register procedure applies to any field in `provider_config`.